**Our telemetry destination on Claude Platform on AWS uses "All except". To exclude one more workspace, is `RemoveTelemetryDestinationWorkspace` the permission to ask for?**

No, ask for `UpdateAccountTelemetryDestination`. An **All except** list is changed through the update route, `POST /v1/organizations/telemetry_destinations/{id}`.

The two per-workspace IAM actions apply only on a destination whose **Workspaces** option is **Selected**. They share one route and act on the workspace named in it:

```text
POST   /v1/organizations/telemetry_destinations/{id}/workspaces/{workspace_id}
       AddTelemetryDestinationWorkspace
DELETE /v1/organizations/telemetry_destinations/{id}/workspaces/{workspace_id}
       RemoveTelemetryDestinationWorkspace
```

Expect your administrator to look closely at the request. `UpdateAccountTelemetryDestination` is account-scoped, needs `Resource: "*"`, and belongs only with principals trusted with all of the organization's telemetry, because a destination can export from every workspace in every region.